"Allow" in the Claude app is what a custom iOS widget (beta on Pro, Max, and Ultra) waits for before it uses a connected app (a connector), location, Claude, or an outside website. Once it's tapped, the widget can use them even while the app is closed. If the "Allow" sheet reads "Can read and make changes," tapping a button in the widget can change things in the connected app, such as archiving an email.